**When a perimeter blocks Claude's Google Cloud access**

A VPC Service Controls perimeter can stop a Claude Tag federated agent access request to Google Cloud, and the remedy is an ingress rule. Before adding one, confirm that the perimeter is really the cause. Open the project containing the service account or the workload identity pool, since that project keeps the record of the refusal in its Policy Denied audit log.